# Questions administrators ask about a managed Claude Desktop deployment

These answers cover Claude Desktop on 3P, the mode in which the app uses an organization's third-party inference provider and receives its configuration from device management.

**Is there one firewall list that fits every deployment?**
No. The required hosts follow from the configuration that you built. The **Egress** section of the in-app configuration window exports the allowlist, and those hosts should be open on the perimeter firewall before rollout begins. Some hosts can be missing from the export, so also open the ones that your enabled features need.

**We use our own inference provider. Can we block `downloads.claude.ai`?**
Only for devices installed with the offline installer variant. On all other devices the app requires that host, whatever the configuration says.

**Where does the managed configuration go on Linux?**
It goes in `/etc/claude-desktop/managed-settings.json`. Setting the file's ownership and permissions correctly is the administrator's task.

**How does the app get onto devices?**
You deploy the Claude Desktop installer to enrolled devices with the software-distribution mechanism that your organization normally uses.

**What does a user see at launch?**
The app loads the managed configuration and detects which inference provider and credentials are configured. On the sign-in screen, the user is offered the option to start in Claude Desktop on 3P.

**Can users still edit settings in the configuration window?**
Not after a managed source sets a key outside the app-behavior keys. From then on the managed configuration applies, the window is read-only, and local values in `configLibrary/` have no effect.